A code reviewer named Tomás is reading a colleague's Zoom setup script and asks what happens if the cleanup step breaks too. He wants to know which failure the calling code will see: the booking problem or the cleanup problem.

In the rollback example from the Zoom plugin's "User and Meeting Creation Chain" guide, the caller sees the original one. The function `provisionUserWithMeetingSafe` creates a user, then a meeting. In its catch block, the `deleteUser` call sits inside a second try/catch:

```javascript
} catch (error) {
  if (createdUser && error.message.includes('meeting')) {
    console.log(`Rolling back: deleting user ${createdUser.id}`);
    try {
      await deleteUser(createdUser.id, accessToken);
    } catch (deleteError) {
      console.error('Rollback failed:', deleteError.message);
    }
  }
  throw error;
}
```

If the deletion throws, `deleteError` is caught and only logged with the text "Rollback failed". Execution continues to `throw error`, so the original provisioning error still reaches the caller.